# Glossary: the executable side of a Claude tool in C#, Go and Java

These terms apply to the tool runner, the beta SDK helper that runs tools when Claude calls them.

**Tool code.** The logic that is paired with a tool's definition and executed on a call. C# names it the `Run` delegate of a `BetaRunnableTool`. Go takes it as a handler function passed to `toolrunner.NewBetaToolFromJSONSchema`. Java takes it as a lambda on a `BetaRunnableTool`.

**Typed input.** Arguments that arrive already shaped as a language value. A Go handler receives its input struct and reads `input.A`; a Java function receives a parsed instance of its input class and reads `input.a`.

**Keyed input.** Arguments looked up by name, the approach in Anthropic's C# example: `toolUse.Input["a"].GetDouble()`.

**Result type.** The type in which tool code returns its output.

| SDK | Returns |
|---|---|
| C# | `BetaToolResultBlockParamContent`, via `Task.FromResult` |
| Go | `anthropic.BetaToolResultBlockParamContentUnion` and an `error` |
| Java | `BetaToolResultBlockParam.Content` |

**`OfText` (Go).** The union field that holds a text result. Numbers are formatted as strings beforehand, and a successful handler returns `nil` for its error.

```go
return anthropic.BetaToolResultBlockParamContentUnion{
	OfText: &anthropic.BetaTextBlockParam{Text: fmt.Sprintf("%d", input.A+input.B)},
}, nil
```

**`ofString()` (Java).** The method on `BetaToolResultBlockParam.Content` that wraps a string as the tool's result.

**Application object (Java).** Something your program already owns, such as a database client or an API wrapper, which the lambda can call. Here `weatherService` is an instance of the application's `WeatherService`, and `GetWeather` is an input class with `location` and `unit` fields.

```java
BetaRunnableTool getWeather = BetaRunnableTool.of(
    GetWeather.class,
    input -> BetaToolResultBlockParam.Content.ofString(
        weatherService.currentWeather(input.location, input.unit)));
```